The deployment config for a comic-script brainstorming platform already holds an `sk-ant-admin...` key, which a job uses to manage team members. A new service must register each studio customer with Anthropic, and reusing that key looks convenient.

That key is the wrong credential for the job. Registering end customers is the work of the user profiles API, which is separate from the Admin API under `/v1/organizations/*` and authenticates differently. On the Claude API, the `/v1/user_profiles` endpoints don't take an Admin API key. They take one of two credentials:

- a Developer API key
- a token with the `workspace:developer` scope

The person or service account behind the credential needs the developer role or higher. The platform should give the new service a credential of that kind, call `POST /v1/user_profiles` once per studio with it, and store each returned `uprof_` ID.